An online coding school uses an agent to review student projects. Instructors keep tweaking its instructions, and the developer wants a whole batch of reviews to run against one exact revision.

Claude Managed Agents (beta) makes this possible because agents are versioned: an update that changes an agent creates a new version. A session can name the version it should use. In the Go SDK, the `Agent` field of `anthropic.BetaSessionNewParams` accepts a typed variant holding both ID and version:

```go
session, err := client.Beta.Sessions.New(ctx, anthropic.BetaSessionNewParams{
    Agent: anthropic.BetaSessionNewParamsAgentUnion{
        OfBetaManagedAgentsAgent: &anthropic.BetaManagedAgentsAgentParams{
            ID:      agent.ID,
            Version: anthropic.Int(agent.Version),
        },
    },
    EnvironmentID: environment.ID,
})
if err != nil {
    panic(err)
}
fmt.Println(session.ID)
```

The version number is wrapped in `anthropic.Int`. On Go SDK 2.16.0 and earlier, the union field is spelled `OfBetaManagedAgentsAgents`, with a trailing s.